**Handoff memo: the EFS provisioning service, for its new Go and C# owners**

You are inheriting the service that turns on Enterprise Frontier Safeguards (EFS) for our customers through the Claude Admin API. It works on linked workspaces, each of which is tied to one customer's user profile, and on buckets that the customers hold. The orchestrator is in Go, the internal dashboard is in C#, and smaller tools exist in other languages.

**The attach request.** One request attaches the customer's bucket and also turns off Anthropic Human Review. In it, `safeguards_storage` and `transcripts_storage` must name the same bucket. Please keep these settings together if you refactor.

**Names for those two fields.** Go and C# agree here: `SafeguardsStorage` and `TranscriptsStorage`. Our Java and PHP tools spell them `safeguardsStorage` and `transcriptsStorage`.

**Names for the lookup filter.** The dashboard lists a customer's registered buckets, which the Admin API calls External Storage, filtered by user profile. Go and C# disagree on this one:

| Tool | Filter |
|---|---|
| Go | `UserProfileIDs` |
| C# | `UserProfileIds` |
| PHP | `userProfileIDs` |
| Java | `.addUserProfileId()` |
| Rust | `.user_profile_ids()` |
| Python, TypeScript, Ruby | `user_profile_ids` |
| CLI | `--user-profile-id` |

**The branch that leaves the API.** When the attach request returns `baa_confirmation_required`, the service should stop working on that existing workspace and notify an operator. The correct next move is to create a new linked workspace in the Claude Console instead.